**Q: Weekly nag for unfinished promises in Slack. What do I type?**

Post this in your own Claude Tag channel, meaning a Slack channel shared by only you and Claude, where you have been forwarding or noting the things you agreed to do:

```text
@Claude every Monday at 9am Pacific, read this channel and post one line per thing I said I'd do that isn't done yet, with how long it's been open. Check anything linked before calling it done. Keep listing each item until I mark it with a ✅.
```

That message schedules a weekly sweep of the channel. Keep the timezone in it, because Claude Tag schedules run in UTC. The middle sentence applies to links Claude can check through the channel's connections, such as a pull request you need to review.